**Tool runner: skipped calls after a failure with two toolsets**

The tool runner in the Claude Python and TypeScript SDKs runs the agentic loop for the browser toolset and the computer toolset, which are in beta. When both toolsets are in one request and a call fails, the runner skips the later calls in that turn that target the same toolset, and only those. The other toolset's calls are unaffected. If a computer call fails, the remaining computer calls of the turn are skipped, while that turn's browser calls are not.